# Choosing a CLAUDE.md Template in claude-md-improver

The claude-md-improver skill, part of Anthropic's claude-md-management plugin, keeps CLAUDE.md files aligned with a codebase. Its templates.md reference offers four complete templates. The choice depends on where the file sits and how much it needs to cover.

**Is the file at the root of a project, with only the basics to record?** Use Project Root (Minimal). It opens with the project name and a one-line description, then has three sections: Commands, Architecture and Gotchas.

**Is it at the project root, but with conventions, variables and tests to explain?** Use Project Root (Comprehensive). It keeps everything in the minimal version and adds four sections: Key Files, Code Style, Environment and Testing.

**Does the file describe one package within a monorepo, or a distinct module?** Use Package/Module. After the package name and its purpose come Usage, which holds an import or usage example, then Key Exports, then Dependencies with the reason each is needed, and finally Notes.

**Is it at the top of a monorepo?** Use Monorepo Root. It starts with the monorepo's name and description, lists the packages in a table, gives a Commands table, and ends with Cross-Package Patterns, which records shared patterns and generation or sync patterns. The Packages table has this shape:

```markdown
| Package | Description | Path |
|---|---|---|
| `<name>` | <purpose> | `<path>` |
```

Of the four templates, Package/Module is the only one without a Commands section, while Monorepo Root is the only one with a table of packages.